Several analysts at an insurance firm report that they can't get into Claude Desktop. Some see a "couldn't verify your browser" message, and others watch a check on the sign-in page that never completes. The firewall already allows every Anthropic host.

What's missing are the third-party hosts for browser checks, which are needed with either the broad or the narrow Anthropic allowlist:

- `hcaptcha.com` and `*.hcaptcha.com` serve the hCaptcha check at sign-in. Blocking them can make sign-in fail with "couldn't verify your browser".
- `challenges.cloudflare.com` serves the Cloudflare checks that claude.ai can show before a page loads, the sign-in page included. When it's blocked, the check doesn't finish.

The administrator allows all three entries. She also notes that Artifacts can load fonts and JavaScript libraries from third-party hosts.